"The AI Investment Firm," a guide from Anthropic, names five main use cases of Claude for portfolio managers and deal partners in the front office. They are generating a morning brief ranked by exposure, answering questions about positions and portfolio companies, running what-if scenarios in the analyst's model, checking diligence files for completeness, and creating dashboards on demand.